**Go SDK: I set `Betas` on `anthropic.ModelListParams` and the field no longer exists. What's the fix?**

Change both the service and the params type. In the Claude Go SDK for API version `2026-10-21`, the `Betas` field is absent from `ModelListParams` and from `ModelGetParams`. Beta headers for model listing are sent through `client.Beta.Models`, whose `List` method takes `anthropic.BetaModelListParams`:

```go
// Before
page, err := client.Models.List(ctx, anthropic.ModelListParams{
	Betas: []anthropic.AnthropicBeta{beta},
})

// After
page, err := client.Beta.Models.List(ctx, anthropic.BetaModelListParams{
	Betas: []anthropic.AnthropicBeta{beta},
})
```

The slice of `anthropic.AnthropicBeta` values carries over as is. Methods on `client.Beta.Models` return `BetaModelInfo` where the non-beta methods return `ModelInfo`, so downstream code may need its types adjusted.